A developer at an analytics vendor has added registration with a Claude account to her connector. It works for individual customers, but a large client on Claude's Enterprise plan reports that employees are never offered it.

That matches how the beta Claude sign-in option for connectors behaves. On the Enterprise plan, the "How do you want to sign in?" dialog box, with its "Continue with Claude" choice, appears only on the connector's test page. Employees who add the connector elsewhere don't get the dialog box and connect through the vendor's login page as usual.

To reach Enterprise organizations, the developer should support auto-connect too. Connecting an organization's users automatically is covered by Enterprise Managed Auth. The sign-in option still serves her users on Free, Pro, Max, Ultra, and Team plans.